Removing a passkey that served to confirm sensitive actions on a user's account leaves an entry in the Claude Compliance API activity feed. To see which passkey is gone, read `credential_id`, where an identifier such as `"sucr_..."` names the removed credential. Callers of `GET /v1/compliance/activities` recognize these removals by the activity type `step_up_credential_revoked`.